A university library's new systems administrator inherits a connection that lets staff query the catalog server through Claude. She opens its settings in claude.ai to record when its tokens run out, but the section she expected is missing and nobody remembers when the connection was made.

She is looking at the page of an MCP tunnel in Claude Enterprise, and a missing **Connect tokens** section marks it as a research preview tunnel. Two other signs identify such a tunnel: the page displays a **Beta** badge, or it shows **Beta token**. Any one of the three signs is enough.

For a research preview tunnel, she reads the guide "Upgrading from research preview" before starting on expiry dates and renewal. The exception is a leaked credential, which she would respond to before anything else.